**`ext-auth` and `ext-skills` in the SEP-3392 transition**

`ext-auth` hosts several Model Context Protocol (MCP) extensions and continues to do so under SEP-3392 (Extension Lifecycle, created 2026-09-25), with each one classified as Stable. Its `specification/stable/` and `specification/draft/` directories held different extensions. Both move under `specification/stable/`, and each receives a `draft/` directory of its own. `ext-skills` goes the other way. It published `specification/stable/`, but there "stable" meant the released revision, so its specification moves to `specification/beta/`.